The team behind a travel-booking assistant keeps adding paragraphs to the instruction file that teaches Claude their itinerary format. Their reasoning is that the file has its own space, so extra text hurts nothing.

That file is the `SKILL.md` of an Agent Skill, and it has no private space. A Skill shares Claude's context window with everything else Claude needs:

* the system prompt
* the conversation history
* the metadata (name and description) of other Skills
* the user's actual request

Skill authors should therefore treat the context window as a public good. In the travel assistant, the itinerary instructions sit in the same window as the traveler's earlier messages, the current question about flights, and the descriptions of the team's other Skills. The team should keep the itinerary rules that Claude lacks and remove paragraphs that do not justify their token cost.